An MCP server can tell directly that a push subscription has ended, since its stream closes, and that a webhook subscription has ended, since either the TTL runs out or the client sends `events/unsubscribe`. A polling client gives no goodbye: its `events/poll` requests just cease, so the SDK relies on lease expiry there. Under the non-normative SDK guidance of SEP-3415, the MCP Events Extension created 2026-10-05, these are the triggers for the teardown hook `on_unsubscribe`.